`ant apply` syncs version-controlled definition files for agents and environments, and it is the recommended way to manage them in Claude Managed Agents. Under this arrangement the CLI performs creates and updates, which make up the control plane. Application code is left with the data plane: running sessions against the stored agent ID. SDK calls such as Python's `client.beta.agents.create` and `client.beta.environments.create` are for cases where provisioning has to be programmatic.